**Do I need a key per linked organization to collect Activity Feed events?**

*Our Claude Enterprise tenant has a parent organization with several linked organizations under it. I'm building a collector that reads events and nothing else, and I was about to request a separate key for each one.*

One key can do it, provided it covers the parent organization. A Compliance Access Key with parent coverage and the `read:compliance_activities` scope reads Activity Feed events for the parent and for all of its linked organizations. A key for a single organization accesses only that organization.

As for permissions, `read:compliance_activities` is the only scope that a feed-only audit pipeline needs. Leave the user data, delete, and organization data scopes unselected. Parent-organization keys are created under Centralized Management at admin.claude.com.